After editing one YAML file on one machine, a developer at a city parking operator considers the login route finished. The operator runs its Claude Enterprise MCP tunnel with Docker Compose on two hosts, and a reviewer finds the change incomplete.

Routing an OAuth authorization server on Docker Compose touches two files. The route goes in `config/mcp-proxy.yaml`:

```yaml
routes:
  docs: http://docs-mcp.example.corp:8080
  auth: https://sso.example.corp:8443
```

Its name is added in `config/tunnel-client.yaml`, beside the existing entries:

```yaml
servers:
  - name: auth
```

Both edits are repeated on each host that runs the tunnel stack. The reviewer also questions the target address. A route exposes each path on its internal host and port to Claude and to any process that can reach the proxy, so an address serving only the OAuth endpoints is the better target when one is available.